**`quickEntryScreenshotsEnabled` and `quickEntryFileSharingEnabled` (macOS)**

`quickEntryScreenshotsEnabled` and `quickEntryFileSharingEnabled` are macOS settings that Claude Desktop v3.6556.1 (2026-10-22) added for third-party deployments. Setting `quickEntryScreenshotsEnabled` to `false` turns off screenshots along with the Screen Recording request. Setting `quickEntryFileSharingEnabled` to `false` turns off attaching the file that is open in another app, along with the Accessibility request. Both keys take effect in two places: Quick Entry, and @-mentions of an app's window.